Citations as good as those from web search became possible for a team's own knowledge base on July 3, 2025. Consider a support assistant whose tool searches help articles: the tool returned results with source attribution, and Claude cited them automatically, with no document workaround involved. This Claude Platform capability for retrieval-augmented generation (RAG) applications launched in beta under the name search result content blocks.